**Q: Multi-agent pipeline on Claude Opus 5.6. After a tool returns, my orchestrator appends "Use the v2 schema." with nothing around it. Any formatting I should add?**

Yes, open the note with a line that introduces it. Claude Opus 5.6 might ignore a decision or handoff note that arrives after tool results when the note has no such lead-in. A bare sentence like yours is that case.

An introduced version could read: "Decision from the planning step follows." and then, on the next line, "Use the v2 schema." The wording is yours to choose, provided the introduction comes first. This guidance is specific to Claude Opus 5.6 on the Claude API, and it covers both decisions and handoff notes placed after tool results.